Extra information about an eval row, such as the name of the dataset it came from, has a dedicated place in a hillclimb report (claude-api skill, state schema v2): `meta`, an object that accepts any keys and values. The same row can also be assigned to `"train"`, `"val"` or `"test"` through `split`, labeled with strings through `tags`, and given input artifacts through `attachments`.

```json
{ "split": "val", "tags": ["billing"], "meta": { "origin": "set-b" } }
```

This fragment shows three of those four fields, all optional members of the `Example` type.